**How do I pick a thinking budget when my traffic is half trivial, half hard?**

*My app sends Claude everything from one-line lookups to tricky planning problems. Any token budget I choose will be wrong for half of them.*

You don't need to pick one. On Claude Platform, Claude thinks through adaptive thinking: for each request, it determines whether to think at all and for how long, and the developer sets no token budget. A hard planning problem gets the reasoning it needs, while a routine lookup stays fast. Traffic like yours, mixing difficult and simple requests, is one of the cases that adaptive thinking suits. The other is agent work, where one step may need careful reasoning and the next needs almost none.